**The Roboflow plugin in the Claude marketplace**

Roboflow appears as a plugin in the Claude marketplace, at claude.com/marketplace/plugins/roboflow. Its tagline reads "Build, search, and run computer vision with Roboflow." The plugin's purpose is to connect an AI agent such as Claude to Roboflow, and the page offers an "Add to Claude" link for doing so.

Computer vision is the field in which software works with images and video. The listing claims that the connection turns an agent into a "computer vision expert." That phrase is the listing's own, and it rests on what the agent receives once connected: Roboflow tools and Roboflow skills. With these, the listing says, the agent can do five kinds of work. It can manage datasets, train models, run inference and build workflows, and it can help build a computer vision pipeline with less friction. Inference here means running a trained model to get results from it.

The listing also names tools by identifier. Four of them begin with the prefix `agent_`:

- `agent_chat`
- `agent_conversation_get`
- `agent_conversations_list`
- `agent_workflow_publish`

Two of these names differ in small ways that matter when typing them. The identifier ending in `_get` uses the singular "conversation," while the one ending in `_list` uses the plural "conversations." Of the four, `agent_workflow_publish` is the one whose name mentions a workflow, the same word that the listing uses when it says a connected agent can build workflows.